**Q: I keep hearing people talk about giving Claude "skills." I'm new to all this. What is a skill, and what would I use one for?**

A skill is a folder of instructions, scripts and resources that Claude loads dynamically to improve its performance on a specialized task. That is how Anthropic's anthropics/skills repository on GitHub defines the term. The purpose is repeatability: a skill teaches Claude how to complete a specific task in a repeatable way. The repository's README offers three examples of such tasks. One is creating documents that follow your company's brand guidelines, another is analyzing data using your organization's specific workflows, and the third is automating personal tasks.